The policy-lookup skill in Anthropic's human-resources plugin spells out what its first three topic areas contain. PTO and Leave covers vacation, sick leave, parental leave, bereavement and sabbatical. Benefits covers health insurance, dental, vision, 401k, HSA/FSA and wellness. Compensation covers pay schedule, bonus timing, equity vesting and expense reimbursement. These are three of the seven common policy topics the skill lists.